# Questions about partial connector transfers in the Compliance API

Connectors are MCP servers that Claude exchanges files with. The Claude Compliance API activity feed, `GET /v1/compliance/activities`, records transfers in both directions, including incomplete ones.

**Which activity shows Claude pulling a file from a connector?**
`claude_file_imported`. It is recorded when Claude downloads a file or just part of one, and `mcp_server_id` (for example "mcpsrv_01Ab...") identifies the connector it came from.

**If only part was downloaded, what does `size_bytes` report?**
It gives the size of the whole file in bytes.

**Why is `file_sha256` null on an import?**
There are three causes: the file was downloaded in parts, the download didn't finish, or the organization has a customer-managed key. When present, the value is the SHA-256 digest of the contents in lowercase hex.

**Does a null `claude_chat_id` mean no chat was involved?**
Not necessarily. It is null when the file wasn't downloaded for a chat, but also when the chat is incognito or couldn't be confirmed.

**Can I see the URL the file came from?**
Only in part. `source_origin` gives scheme, host and port, such as "https://files.example.com", and omits the path and query. When the host could contain a key or token, it appears as its match in the connector's host list, such as "*.example.com", or as "credential-redacted.invalid". The field is null for an organization with a customer-managed key.

**How does an incomplete transfer look in the outbound direction?**
A `claude_file_exported` activity whose `export_destination` is "connector" sets `destination_confirmed`. True means the destination confirmed that it received the whole file. False means it gave no such confirmation, yet some or all of the file was sent and the destination may have kept it.